An operations analyst at a publishing house is building a spreadsheet of the Slack workspaces set up in Claude Tag, and he needs to know which columns he can fill from Terraform.

The Anthropic Terraform provider (public beta) returns those workspaces through the data source `anthropic_beta_claude_tag_slack_workspaces`. Each entry in its `items` list has six read-only attributes:

- `id`: the workspace's identifier, starting with `slws_`.
- `created_at`: the time the workspace was set up.
- `updated_at`: the time Claude Tag's record of the workspace last changed.
- `settings`: what the workspace itself stores or, with `include_inherited`, what applies in it.
- `slack`: Slack's own identifier for the workspace.
- `sources`: for each setting, the settings level its value comes from.

The first three are strings. The last three are nested attributes, so `slack`, for example, holds the identifier as `workspace_id`.